Calibrating effort, the setting for how hard Claude works, often means running an evaluation across several models and effort levels. Claude Code can automate that search when an evaluation is available: the evaluation is divided into train and test sets, configuration changes are proposed with the aim of lowering cost at baseline performance, failing train examples are read to decide what to fix, and the end result is scored on test cases that were held out. The command, from Anthropic's claude-api skill, is:

```
/claude-api hillclimb
```